**I'm building an adoption dashboard with the Anthropic Ruby SDK. Is there analytics data on connector file activity or on plugins?**

There is, from two December 2026 releases of the Anthropic Ruby SDK.

Version 2.22.0, released on 2026-12-16, added plugin IDs to organization plugin analytics.

Version 2.23.0, released on 2026-12-18, added connector file upload and download counts to user analytics. It also added each user's tagged request count to the analytics users report.

A dashboard that needs only plugin IDs can run on 2.22.0. One that shows connector file counts or tagged request counts needs 2.23.0 or later.